`No project is found with the provided id.` is the message of a 404 `not_found_error` from the Claude Compliance API. The project detail, attachments, and collaborators endpoints send it when the project ID does not exist or has been deleted. The delete endpoint, `DELETE /v1/compliance/apps/projects/{project_id}`, reports the same situation with a different message:

```text
No project found with provided id, or it has already been deleted.
```